**GitHub in a Cowork project**

The **GitHub** option brings files from a GitHub repository into a Cowork project, which is a set of local folders, instructions and memory that Claude Desktop applies to each session. It is available when your organization deploys Claude Desktop with its own model provider and has set up the GitHub connector. On the project's page, add files, choose **GitHub**, then pick a repository, a branch, and the files. Claude Desktop copies the text files among them to your computer. In organizations that have turned on the project coordinator, projects offer neither **GitHub** nor **Sync now**.